Jonas works in HR and has abandoned onboarding chats before, when a "single question" turned out to hide a screenful of smaller ones. He asks whether setting up his company's AI review tool will go the same way.

The cold-start-interview skill, the setup interview of the ai-governance-legal plugin in Anthropic's claude-for-legal repository, sets a batch size for Claude. The rule "Never ask more than 2-3 questions in one turn" means 2-3 answerable prompts, counting subparts. One question with 5 subparts counts as 5 questions and is over the limit.

The skill's test is whether the user can answer without scrolling: questions that don't fit on one screen are too many. It also prefers structured tap-through questions where possible, because they require neither scrolling nor typing.